**Can someone give me a curl command for pulling a spend limit from the Claude API? I'm not sure how the key gets passed.**

This calls Get Spend Limit, the endpoint in the beta organization API that retrieves one spend limit (a cap on metered spend for one scope and period) by its ID:

```bash
curl https://api.anthropic.com/v1/organizations/spend_limits/$SPEND_LIMIT_ID \
    -H 'anthropic-version: 2026-10-21' \
    -H "Authorization: Bearer $ANTHROPIC_API_KEY"
```

Set `SPEND_LIMIT_ID` to the ID of the limit and `ANTHROPIC_API_KEY` to your key before running it. The key travels in the `Authorization` header as a Bearer token, and the double quotes around that header let the shell expand the variable. The `anthropic-version` header is optional on this endpoint.